**Checking that text appears, is absent, or occurs N times in a Claude Code plugin eval**

To test whether Claude's output in a plugin eval contains some text, lacks it, or contains it an exact number of times, a Claude Code grader can run a JavaScript regular expression against a chosen `target`. Presence is the default test. Absence is written `match: not_contains`, and a fixed count is written `match: "count:N"`. Ignoring case needs `flags: i`, since an inline `(?i)` inside the `pattern` won't work. The grader that does all this under `claude plugin eval` (Claude Code v2.1.269 or later) is `type: regex`.

```markdown
---
type: regex
pattern: "TODO"
match: not_contains
---
```